**We run Claude Code with our company's API keys. Does our Legacy ZDR agreement reach it, and does that include usage stats?**

Legacy zero data retention (Legacy ZDR), the arrangement where Anthropic generally doesn't keep prompts or responses at rest once the response is returned, does apply to Claude Code when the API keys come from a Commercial organization. That means an organization under Anthropic's Commercial Terms of Service, as distinct from a consumer Claude account.

Usage stats are treated differently. When metrics logging is enabled in Claude Code, productivity data such as usage statistics is exempted from Legacy ZDR, and it may be retained. Claude Code on Claude Enterprise is a different case again: it falls outside Legacy ZDR and has a ZDR offering of its own.